Every day begins the same way for Tomas, a sales manager at a flooring distributor: coffee, then a long stretch of working out what today requires of him. He also has two jobs he keeps putting off, getting a meeting onto the calendar and pulling numbers into one view.

Claude Duet, Anthropic's proactive agent in research preview, follows a daily rhythm that fits this. It briefs the user every morning, drafts next steps, and then goes quiet until something needs the user. For the postponed jobs, Tomas would send it a message. When sent a message, Claude Duet can set up a meeting or build a dashboard, and it shares the result when it is done. The briefing arrives on Claude Duet's initiative, while the meeting and the dashboard start from his request.